**Q: What do `external_key.failed` and `external_key.recovered` mean? They showed up among the event types for our Claude Platform organization webhooks.**

They report on customer-managed encryption keys. Anthropic added both event types to organization webhooks, a beta feature, on November 16, 2026.

- `external_key.failed` is sent when your key management service keeps refusing a customer-managed encryption key. The trigger is continued refusal by that service.
- `external_key.recovered` is sent when the key works again.

The two form a pair, so a webhook handler can open an alert on the first event and close it on the second. When the failure event arrives, your own key management service is the place to investigate, since it is the system refusing the key.